**`HEALTHCHECK` in the MCP Inspector Docker image**

The `HEALTHCHECK` in `ghcr.io/modelcontextprotocol/inspector`, the container image of the MCP Inspector (a tool for testing Model Context Protocol servers), probes the web UI at whatever address the `HOST` variable binds. When both `INSPECTOR_TLS_KEY_PATH` and `INSPECTOR_TLS_CERT_PATH` are set, the probe goes over `https`. The `--cli` and `--tui` modes run no web server, so the check recognizes them from the container's arguments and reports the container as healthy for as long as they run.